Imagine requests from ten different customers flowing through the same workspace with Enterprise Frontier Safeguards (EFS) on. A platform offering EFS to customers, in beta, is allowed to share a workspace this way, and each request then has to show whose it is. Anthropic separates one customer's or application's requests from everyone else's, the platform's included, by an ID that every request carries. The API record behind that ID is the user profile.